**`/invite @Claude` before a fork**

`/invite @Claude` adds Claude to a Slack channel. It matters for Claude Tag's `!fork` command, which continues a thread's conversation in a new thread, because Claude must be a member of the destination channel. If Claude isn't in the public channel yet, the user invites it there first and then runs the fork from the original thread. The user has to be a member of that channel too.

```text
/invite @Claude
```